Anthropic can't read a review response that was encrypted with another KMS key, so responses uploaded to an Enterprise Frontier Safeguards (EFS) bucket on Amazon S3 have to rely on the bucket's default encryption. The people who upload them need two KMS permissions on the bucket's key in their IAM policies, `kms:GenerateDataKey` and `kms:Decrypt`. They also need the S3 write permission, `s3:PutObject`, on the path `review-responses/*`.